**Q: My understanding is that in Anthropic's AI-native SDLC playbook the git history itself is where the planning evidence lives. Have I got that right?**

A: That's right. For Stage 1: Plan, the playbook names the committed intent.md, the proto-spec describing the idea, as the governance evidence. It carries the author, the timestamp and the full revision history, logged in the git history of the intent home, the shared version-controlled location for these files. Approval belongs to the product owner. The accept or reject decision that sends the intent into Stage 2: Design is recorded as the merge or as the closing review.